**My multi-agent system's input bill is huge even with prompt caching on. All workers use the same context, so why?**

Check whether the workers' prompts are actually identical. Claude prompt caching is a prefix match on exact bytes. If N parallel workers each assemble a slightly different prompt over the same context, they write N separate cache entries, and no worker reads another's entry.

When input cost is the dominant expense, two designs convert those writes into reads. One is to run fewer lanes over a shared prefix that is byte-identical across them. The other is to have a single worker make N sequential passes. Timing matters too: an entry is readable only after the first response begins streaming, so lanes launched at the same instant can't read from each other.